Either you or Anthropic deals with the question of which customers can get zero data retention (ZDR) through your platform. If Anthropic told you that your end customers apply to it for ZDR, they send the application to Anthropic and you leave the checking alone. An organization that has to do the checking itself follows the path called "Check which end customers are eligible," while the other path for Claude API user profiles is named "Let end customers apply for zero data retention."